# Which Delete Environment request fits your platform?

The beta Delete Environment operation removes an environment by ID on the Claude API, on Claude Platform on AWS and on Google Cloud (Anthropic managed). The method is DELETE everywhere, and the requests share two headers: `anthropic-version: 2026-10-21` and `anthropic-beta: managed-agents-2026-04-01`. The URL, the credential and the place where the workspace is named depend on the platform.

**You call Anthropic directly with an API key.** Send the request to `https://api.anthropic.com/v1/environments/$ENVIRONMENT_ID` and add `-H "Authorization: Bearer $ANTHROPIC_API_KEY"` to the curl command.

**You use Claude Platform on AWS.** The address is regional: `https://aws-external-anthropic.$AWS_REGION.api.aws/v1/environments/$ENVIRONMENT_ID`. The request is signed with SigV4, which curl handles through these options:

```bash
--aws-sigv4 "aws:amz:$AWS_REGION:aws-external-anthropic" \
--user "$AWS_ACCESS_KEY_ID:$AWS_SECRET_ACCESS_KEY" \
-H "x-amz-security-token: $AWS_SESSION_TOKEN" \
-H "anthropic-workspace-id: $ANTHROPIC_AWS_WORKSPACE_ID"
```

**You use Google Cloud (Anthropic managed).** The credential is a bearer token printed by gcloud, sent as `Authorization: Bearer $(gcloud auth application-default print-access-token)`, and the address is longer:

```
https://claude.googleapis.com/v1/projects/$ANTHROPIC_GOOGLE_CLOUD_PROJECT/locations/global/workspaces/$ANTHROPIC_GOOGLE_CLOUD_WORKSPACE_ID/invoke/v1/environments/$ENVIRONMENT_ID
```

| Platform | Credential | Where the workspace goes |
|---|---|---|
| Claude API | API key as bearer token | not sent in the basic curl request |
| Claude Platform on AWS | SigV4 signature plus session token | `anthropic-workspace-id` header |
| Google Cloud (Anthropic managed) | gcloud access token as bearer token | URL path, after the project and `locations/global` |

A script that moves from AWS to Google Cloud therefore takes the workspace out of a header and writes the project and workspace ID into the path.